`simple_calculation.py` is a script listed under "Available Scripts" in the CLAUDE.md context file of the Chief of Staff agent, an example in the Claude Agent SDK recipes of Anthropic's claude-cookbooks repository. The file describes it as a "Quick financial metrics calculator for runway and burn rate analysis." It also tells the agent where the script is located:

```
./scripts/simple_calculation.py
```